The sales team at a recipe-planning company wants a live demo bot by Friday, and the quickest route seems to be the Google Cloud project that already serves the company's restaurant clients. That project has Enterprise Frontier Safeguards (EFS) turned on. EFS is in beta (Preview on Google Cloud) and keeps retained prompts and responses in the company's own Cloud Storage bucket.

The demo has to run somewhere else. On Claude Models on Google Cloud (Google managed), an EFS project refuses any request to an EFS-covered model unless the request names an active user profile, the per-customer ID that starts with `uprof_` and is sent in the `anthropic-user-profile-id` header. The EFS project is reserved for end customers with EFS. The company's own traffic, including the demo, belongs in a different Google Cloud project, and so does traffic for any restaurant that has not been onboarded to EFS.